**Troubleshooting: six months as an MCP Member, but no merge rights**

*Symptom.* A Member of the Model Context Protocol (MCP) project has held that role for more than six months and expected to become a Maintainer, the area steward role with operational responsibility, merge rights and release participation. No promotion has happened.

*Cause.* The MCP contributor ladder in SEP-2148 (created 2026-01-15) lists 6+ months as a Member as the minimum for Maintainer. Its timelines are minimum contribution periods that guard against rapid privilege escalation, and they do not guarantee advancement. Promotion is discretionary and can take longer.

*What to check.* Compare the record of work with the ladder's four guiding principles:

- **Earned Trust:** advancement rests on meaningful contributions, good judgment and sustained engagement, not tenure alone.
- **Multiple Growth Pathways:** more than one kind of work counts.
- **Transparency:** the criteria are explicit and consistently applied.
- **Alignment With MCP Goals:** the contributor shows commitment to advancing MCP beyond an employer's interests.

*The reverse case.* Someone with four months as a Member cannot advance early through the normal process. An exception requires explicit Core Maintainer approval with a documented rationale.

*Caution.* SEP-2148, a Process-type SEP by David Soria Parra (also its sponsor) and Sarah Novotny, submitted as PR #2148, has Final status. It is kept as a historical record of the accepted design and does not show later changes. For authoritative requirements, consult the current MCP specification and its changelog.